The first lesson Anthropic's Lina Ochman took from the Claude SMB Tour, a series of small business workshops, was that AI levels the playing field for non-technical entrepreneurs and their employees. She reported on September 10, 2026 that 80% of registrants ran companies with 5 to 50 employees. The industries skewed toward construction, manufacturing, logistics, trades and the professional services firms that serve them. What surprised her most was how many owners and operators with no software background were building tools for their own pain points.